`anthropic` 2.19.0 was the first release of the Python SDK to include permission policies on custom tools for Claude Managed Agents. Under a permission policy, a tool call can pause for approval, and a client handles each custom tool call by its `evaluated_permission` value, such as `allow` or `ask`. The async reference custom tool loop lists 2.19.0 as its minimum SDK version.